# Good Practice for Slash Commands That Take Input

Anthropic's plugin-dev toolkit includes a command-development skill that sets out seven best practices for Claude Code slash commands, the Markdown prompt files users invoke as `/command-name`. A command should have a single responsibility, "One command, one clear purpose." Its description should be clear enough to make it discoverable in `/help`. Arguments should always be documented with `argument-hint`, and `allowed-tools` should be the most restrictive setting available. The last three practices are testing thoroughly so that all features work, adding comments to explain complex logic, and handling errors such as missing arguments or files.

Two of the skill's example commands show where the argument and error practices apply. The first takes positional arguments, where `$1` is the first value supplied and `$2` the second:

```markdown
---
description: Deploy to environment
argument-hint: [environment] [version]
---

Deploy to $1 environment using version $2
```

The second prefixes the first argument with `@`, the file reference syntax, so the prompt includes the contents of the path the user supplies:

```markdown
---
description: Document file
argument-hint: [file-path]
---

Generate documentation for @$1
```

Both document their inputs in `argument-hint`. Neither short version deals with an omitted version or a path to a missing file, the kinds of cases the error-handling practice asks authors to consider. The refine step, last in the skill's development workflow, is where authors handle edge cases, improve prompt clarity, add examples in comments and document requirements.